Interleaved thinking is a Claude API feature that enables Claude to think in between tool calls. Anthropic launched it in beta on May 22, 2025, the same day as Claude Opus 4 and Claude Sonnet 4. At launch, enabling it required this beta header value:

```
interleaved-thinking-2025-05-14
```